# Troubleshooting: an MCP server's tools are missing in a Python Agent SDK session

**Symptom.** Your application uses `ClaudeSDKClient` from the Python Agent SDK, and the tools of one MCP server do not seem to be available.

**First check.** Call `ClaudeSDKClient.get_mcp_status()`. It gives back an `McpStatusResponse`, a `TypedDict` with one key, `mcpServers`, whose value is a list of `McpServerStatus` entries. Looping over the response itself yields the key name, so loop over `response["mcpServers"]`.

**What every entry has.** Two fields are always there: `name` and `status`. The `status` value is one of five strings: `"connected"`, `"failed"`, `"needs-auth"`, `"pending"` or `"disabled"`. A test for `"failed"` alone misses the other three values that are not `"connected"`.

**What an entry may have.** The remaining fields are optional, so read them with `.get()`:

- `error` is the message given if the server failed to connect.
- `serverInfo` holds the server's name and version as `{"name": str, "version": str}`.
- `config` is the server's configuration, typed `McpServerStatusConfig`.
- `scope` is the configuration scope.
- `tools` lists the tools that the server provides, each with `name` and `annotations` fields.

**Diagnostic helper.**

```python
def diagnose(response):
    # response is the value returned by get_mcp_status()
    for server in response["mcpServers"]:
        print(server["name"], server["status"])
        if server["status"] == "failed":
            print("  error:", server.get("error"))
            print("  config:", server.get("config"))
        elif server["status"] == "connected":
            print("  info:", server.get("serverInfo"))
            print("  tools:", [t["name"] for t in server.get("tools", [])])
```

For a failed server, compare the reported `config` with the one you intended and read `error`. For a connected server, check whether the tool name you expect is in `tools`.